# Code review: an organization cleanup function in the Anthropic Python SDK

The function under review uses the Anthropic Python SDK to detach a workspace from a federation rule and then retire the rule and a service account. `client` is the SDK client.

```python
def cleanup(client, rule_id, workspace_id, account_id):
    org = client.organization
    org.federation.rules.workspaces.remove(rule_id, workspace_id)
    org.federation.rules.delete(rule_id)
    org.service_accounts.delete(account_id)
```

**Comment 1: the `remove` arguments are wrong.** The signature is `remove(workspace_id, *, federation_rule_id)`. The bare `*` makes `federation_rule_id` keyword-only, and `workspace_id` leads. The sibling methods `list` and `add` take the rule ID first, so their order does not carry over. A correct call sends DELETE /v1/organizations/federation_rules/{federation_rule_id}/workspaces/{workspace_id} and returns a `WorkspaceRemoveResponse`.

**Comment 2: federation rules are archived.** No `delete` is listed for them. Their `archive(federation_rule_id)` posts to the rule's ID path plus `/archive` and returns the `FederationRule`. Federation issuers work the same way through `issuers.archive(federation_issuer_id)`.

**Comment 3: service accounts are archived too.** `archive(service_account_id)` sends POST /v1/organizations/service_accounts/{service_account_id}/archive and returns a `ServiceAccount`. That resource's other methods are `create(**params)` (POST /v1/organizations/service_accounts), `retrieve(service_account_id)` (GET on the ID path) and `update(service_account_id, **params)` (POST on the ID path), all returning `ServiceAccount`, plus `list(**params)`, which returns `SyncPageCursor[ServiceAccount]`.

The corrected version:

```python
def cleanup(client, rule_id, workspace_id, account_id):
    org = client.organization
    org.federation.rules.workspaces.remove(workspace_id, federation_rule_id=rule_id)
    org.federation.rules.archive(rule_id)
    org.service_accounts.archive(account_id)
```